A solo developer is moving a podcast network's episode archive into Sanity for the first time. Her questions are less about individual entries than about how things should be done: which rules apply, how a migration goes and where the documentation explains a feature. She wonders whether linking Claude to Sanity helps with that kind of question.

Among its 24 tools, the Sanity connector in the Claude marketplace includes four for rules and guidance:

```
get_sanity_rules
list_sanity_rules
migration_guide
read_docs
```

Two concern Sanity rules, with list_sanity_rules named for listing them and get_sanity_rules for fetching them. The move itself corresponds to migration_guide, and read_docs is the tool named for reading documentation. The same connector also holds the tools for creating projects, datasets and documents, such as create_project, create_dataset and create_documents_from_json.